**Worked example: a free user and a paid user on Perplexity**

Suppose two people use Perplexity, the conversational answer engine, under the setup that Anthropic's customer story described. One has the free version and the other pays.

**What they shared.** Perplexity served Claude models to both versions of its search engine through Amazon Bedrock, the AWS service it used as infrastructure for AI development. Those Claude models ran alongside large language models that Perplexity built internally.

**The free user.** The Claude model in Perplexity's free tier was Claude 3 Haiku. Anthropic's story called it the fastest and most cost-effective model for its intelligence category, and said it let Perplexity give non-paying users high quality while keeping financial sustainability intact.

**The paid user.** This person had a choice of Claude 3 Opus or Claude 3.5 Sonnet. Perplexity offered these two as a more premium experience for users who require the most advanced reasoning and want top performance. If the paid user cared about response time, the relevant claim from Anthropic's story was that Claude 3.5 Sonnet ran 2x faster than Claude 3 Opus at similar intelligence. The story considered that gain, plus cost-effective pricing, to make Claude 3.5 Sonnet ideal for complex, context-sensitive tasks.

**How answers were shaped.** Perplexity infrastructure engineer Aarash Heydari said the company had customized Claude to bring its outputs in line with Perplexity's ideal vision of how an answer should be presented. He added that answers from Claude 3 Opus were excellent even out of the box, and that users were happy with them.